Nine models, none from the Claude Mythos family, support SDK retries of refused Messages API requests on Claude Platform on AWS. The Fable family contributes Claude Fable 5.2, 5.1, and 5. The Opus family adds Claude Opus 5.6, 5.5, and 5. Claude Sonnet 5.6, Claude Sonnet 5.5, and Claude Haiku 5.5 complete the set. The capability, currently in beta, is client-side fallback, middleware that you add to the SDK client along with your fallback models.